A retailer's onboarding job updates Claude's Slack settings for each new store. One request fails with `404` and carries no error code, so the developer can't tell whether an ID is wrong or access is broken.

For the Claude Tag API (beta, Claude Enterprise organizations only), one test separates the cases: list your workspaces with no filter, reusing the failed request's key and headers. Because that call names no resource, its status points to the cause.

* With `200`, fix the IDs. Something in the path, body or query wasn't found, isn't your organization's, or refers to an Enterprise Grid workspace that hasn't been set up yet.
* With `404`, either `anthropic-beta: experimental-claude-tag-2026-10-21` is missing or the API isn't enabled for the organization.
* With any other status, resolve that error before returning to the original request.